**Worked example: a display-only revenue chart in an MCP app**

The `build-mcp-app` skill, part of the mcp-server-dev plugin in the anthropics/claude-plugins-official repository, adds interactive UI widgets that render inline in chat. Its widget-templates reference includes a display-only shape for charts and previews. A widget of this kind renders and does nothing more: it never calls `sendMessage`, the method that picker and confirm widgets use to post a user message into the conversation.

The tool behind such a widget should return a text summary alongside it, so that Claude can keep reasoning while the user looks at the visual. The server registers the tool with `registerAppTool`, passing the server, the tool name, a config object and a handler:

```typescript
registerAppTool(server, "show_chart", {
  description: "Render a revenue chart",
  inputSchema: { range: z.enum(["week", "month", "year"]) },
  _meta: { ui: { resourceUri: "ui://widgets/chart.html" } },
}, async ({ range }) => {
  const data = await fetchRevenue(range);
  return {
    content: [{
      type: "text",
      text: `Revenue is up ${data.change}% over the ${range}. Chart rendered.\n\n` +
            JSON.stringify(data.points),
    }],
  };
});
```

The config carries a `description`, an `inputSchema` and a `_meta.ui.resourceUri` value that ties the tool to the widget's HTML. The handler returns one text content block made of three parts: a readable summary line, a blank line (`\n\n`) and the data points serialized as JSON.

Inside the widget, the `app.ontoolresult` handler undoes that packing. It reads `content[0].text`, skips past the blank line, parses the remainder and draws on a `<canvas>` element with the id `chart`:

```javascript
app.ontoolresult = ({ content }) => {
  const text = content[0].text;
  const jsonStart = text.indexOf("\n\n") + 2;
  const points = JSON.parse(text.slice(jsonStart));
  drawChart(document.getElementById("chart"), points);
};
```

The template leaves the body of `drawChart` for the developer to fill in.